`@anthropic-ai/sdk` has to include the 2026-07-01 Managed Agents update for the road trip planner quickstart to type-check. The quickstart's debugging guide, in anthropics/claude-quickstarts, lists three things `tsc` may reject: `event_deltas`, `injection_location`, and the `lib/sessions/accumulate` import. A rejection of any of them means the installed SDK predates that update, and the fix is to upgrade `@anthropic-ai/sdk`.